A team running Claude Fable 5.1 alone may wonder whether the newer version costs more. On Anthropic's internal defect-search benchmark it cost less at all three effort settings and also scored higher. At `high`, cost fell 21% while the score rose 6.1 points. At `medium`, the saving was 37% with 3.8 more points, and at `low` it was 32% with 3.6 more points. The model behind those improvements was Claude Fable 5.2, also running alone.